`DeletedTelemetryDestination` is the object that the Claude API's Delete a Telemetry Destination endpoint returns to confirm a deletion. It has two fields: `type`, which is `"telemetry_destination_deleted"`, and `telemetry_destination_id`, a string with the ID of the deleted destination (`tdst_...`). A 200 response has this shape, with a placeholder standing in for the ID:

```json
{
  "telemetry_destination_id": "telemetry_destination_id",
  "type": "telemetry_destination_deleted"
}
```